The operations lead at an advisory firm is writing a short guide for colleagues and needs to tell them which approvals they will be asked for while an assistant prepares their client reviews.

In Anthropic's Claude for Financial Advisors plugin, the `/pre-meeting` skill, which assembles a prep document for a client review meeting, asks the advisor to agree to two things only. The first is saving a portfolio to the analytics platform, which the skill numbers as source 8 among its data sources. The second is running a report on a report-only portfolio system, part of source 2. Gathering data needs no permission question, and nothing is saved without the advisor's agreement. The save matters because the platform's risk and stress-test analytics run only on a saved portfolio, so the guide can tell colleagues that declining the save means a prep document without them.